Building the conversation summary ahead of time, rather than when the context fills up, is the key difference of instant compaction in the Claude Cookbook's Python recipe for long Claude conversations. Following each assistant reply, two checks, `_should_init_memory()` and `_should_update_memory()`, decide whether a background memory update begins. Callers see the outcome in a third return value: `"initializing"` when no summary exists yet, `"updating"` when one does, and `None` when neither check passed. The method doing this is `InstantCompactingChatSession.chat()`.

```python
response, usage, background_status = session.chat(message)
if background_status:
    print(f"\n [Background] Proactively {background_status} session memory...")
```